**Naming a stub for a mods API call**

`on` registers stubs in a Claude Code mod test, and a stub is a hook that answers in Claude Code's place. For a mods API call, the stub's name is the call's name with the leading `$.` removed. A stub named `store.get` therefore answers the mod's `$.store.get`, and one named `model.complete` answers `$.model.complete`.

```typescript
on('store.get', () => ({ value: 7 })) // answers the mod's $.store.get
```